Who at a funeral home should press the connect button? The maker of an obituary-drafting tool can't answer that yet, and the help text beside the button is blank while the first homes wait to pay for their own Claude usage.

The button starts Linked billing, a beta feature of Claude Platform OAuth. One approval connects the funeral home's Claude organization to a user profile, the tool's record of that customer, so that Claude API requests can be billed to the home. Approval is restricted: only a person with the Admin or Billing role in the customer's Claude organization can give it. A funeral director who drafts notices daily but holds neither role can't approve. The product should state this before real customers link, for example: "Someone with the Admin or Billing role in your Claude organization must approve this connection."